A construction scheduler's assistant needs to reach crew calendars that already sit behind an MCP (Model Context Protocol) server. The developer would rather not relay every call by hand.

The Claude API offers the MCP connector, used by sending `mcp_servers` in a `/v1/messages` request. A second feature, MCP tunnels, has its own endpoint, `/v1/tunnels`, and is a research preview.

Neither is eligible for zero data retention, whether Legacy ZDR or the beta EFS ZDR, and neither is eligible for HIPAA readiness. The connector's data is retained according to Anthropic's standard policy. For tunnels, the data-flow boundary and the subprocessors are described under Security model on the MCP tunnels on Claude Platform page. An organization with a ZDR arrangement shouldn't expect the API to block these features; data that they handle falls outside the arrangement.